Setup in Claude Cowork can be repeated, so a person who wants to go back over their role, plugin, or connected tools can do so at any point by running the `/setup-claude` skill. People who are new to Cowork have a second way in: they are shown a banner labeled Set up Cowork, which leads into that identical flow.